**Checking the state of an environment's work queue**

A developer who wants to see how an environment's work queue stands, for instance whether items are waiting to be picked up, can ask the Claude API for that queue's statistics. The request is a GET to `/v1/environments/{environment_id}/work/stats`, with the environment's ID filled in. Because the endpoint is in beta, its examples send `managed-agents-2026-04-01` in the `anthropic-beta` header. The endpoint's name is Get Queue Statistics.